How does an operator know that a rescued set of session files is complete? After copying `/workspace` from a self-hosted Claude Managed Agents session, two signs matter: the copy finished without printing an error, and the archive's listing contains the expected files. That listing comes from `tar -tf`. When the files are extracted, the destination should be a folder with nothing in it. Checking is worthwhile before archiving the session, because an archived session can lose its volume at any time.